The founder of a board-game rules assistant is curious whether the encryption key she set up is really being used. Her developer offers to build a small counter inside the app that guesses at key activity from request volume.

No counter is needed. On Claude Platform on AWS, a customer-managed encryption key (CMEK) is an AWS KMS key in the company's own AWS account, attached to a workspace. Once the attached key takes effect, AWS CloudTrail records the calls made to it. The developer can look in CloudTrail for calls to that KMS key rather than estimating them. The condition matters: the Claude Console message **Workspace settings updated.** appears after the attachment is confirmed, while the CloudTrail recording is tied to the key taking effect for the workspace.